**Do I need to set the new API version in my Helm values when moving self-hosted Claude Managed Agents sandboxes to Agent Sandbox `v1beta1`? I have `gke.sandboxAPIVersion` in there.**

You remove that value. Step 2 of the move on GKE has you open each environment's sandbox values file, `cma-values.yaml`, and delete `gke.sandboxAPIVersion` if you set it. Files that never had it need no removal.

While the file is open, look for `image.tag` or `image.references`. Wherever either appears, confirm that it matches the release your server runs. Repeat both checks for every environment's file before step 3, which upgrades the sandbox chart with these values.